The architecture diagram for a car-wash loyalty app has an arrow from the PHP server to Amazon Bedrock, labeled `InvokeModel`. The developer who has to add Claude-written reward messages wants to know which class sits behind that arrow.

In the Anthropic PHP SDK, the `InvokeModel` API belongs to the `bedrock-runtime` integration, and its client is `Anthropic\Bedrock\Client`. The class has two static constructors, meaning methods called on the class that return a client: `::fromEnvironment()` and `::withCredentials()`. Either one is a supported way to create it. With the first, the setup looks like this:

```php
$client = \Anthropic\Bedrock\Client::fromEnvironment();
```

The same namespace holds `Anthropic\Bedrock\MantleClient`, which serves the other Bedrock integration, `bedrock-mantle`. Because the diagram names `InvokeModel`, the loyalty app needs `Anthropic\Bedrock\Client`.